A 405 on a manual run of a Claude Managed Agents deployment means curl defaulted to GET, according to the launch-your-agent skill's troubleshooting list. The fix is an explicit `-X POST` together with a `{}` body:

```bash
curl -X POST -d '{}' "$BASE/deployments/$DEPLOYMENT_ID/run?beta=true" "${H[@]}"
```

Here `BASE` is `https://api.anthropic.com/v1` and `H` is the skill's array of request headers. A manual run creates a session immediately.